**Tracing the deployment decisions behind Claude Opus 5.5**

Claude Opus 5.5 was released on September 22, 2026, and is offered on the Claude API, Amazon Bedrock, Microsoft Foundry and other platforms. A release date and a platform list describe availability. Anyone who wants the deployment decisions made for the model needs a different record, the same one that holds its safety evaluations. That record is called the system card, and the Claude Opus 5.5 edition is at https://www.anthropic.com/claude-opus-5-5-system-card.